**Q: Our sales playbook is already built in the commercial-legal plugin. If I now build the purchasing side, the sales positions stay as they are, correct?**

Correct. When the cold-start-interview skill in Anthropic's commercial-legal plugin runs with `--side`, it tells Claude to leave an already populated other side untouched. Afterward it updates the `**Active side:**` marker in the `## Playbook` section of the practice profile. In your case both sides end up populated, so the marker becomes `both`. If only one side has been built, the marker reads `sales` or `purchasing`.

The flag also works when neither side is populated yet. It builds the side you asked for, and the other side stays a placeholder pointer until you run `--side <other>`.